**Read-only guarantee (On-Call Kit)**

The read-only guarantee in the ONCALL.md policy of Anthropic's On-Call Kit states: "This agent never changes the state of any monitored system." Its only outputs are messages in the channel; entries in the log files `lessons.md`, `paging-log.md` and `eval/shadow-log.md`; updates to the weather report page, a standing status report, only if the team opted in; proposed diffs as PRs; and pages, where a pager is bound. There is no allowlist and nothing to configure. All mitigation is performed by humans.